When auto mode falls back to classifier requests that are billed, Claude Code users in the VS Code and JetBrains panels used to see only a warning line they could not answer. Release 2.1.281 replaced that line with a question offering two choices. The changelog lists this under its VSCode entries and calls it a Continue/Stop prompt.